Amara looks after infrastructure at a travel startup. Her deployment jobs trade tokens from an identity provider for Anthropic API access, and a separate internal app also signs in with provider tokens. She has been stitching together logs from both to see every attempt.

One activity type in the Claude Compliance API covers both cases. In the feed at `GET /v1/compliance/activities`, `platform_federated_authentication` is recorded when a federated workload identity tries to exchange an OIDC token for Anthropic API credentials, and also when an OAuth app tries to authenticate using a token from its identity provider.

```
GET /v1/compliance/activities?activity_types[]=platform_federated_authentication
```

Because the type describes attempts, it is not limited to successes. Amara reads `status.outcome` to learn whether each one succeeded or was denied.